**Where to find a sample for each common testing pattern**

Finding the buttons, links and inputs on a page is demonstrated in `element_discovery.py`. Working with local HTML through file:// URLs is shown in `static_html_automation.py`. Recording console logs while an automation runs is the subject of `console_logging.py`. These three scripts are the reference files in the `examples/` folder of the webapp-testing skill, which belongs to Anthropic's anthropics/skills repository on GitHub.